**Q: Strange one: my logs show that the token was issued successfully, yet Claude told me "Authorization with the MCP server failed." Our token handler does a few slow lookups. Is there a time limit?**

There is. Claude waits up to 10 seconds for your connector's `/token` response. If no response bytes arrive in that window, the OAuth flow fails with that message, even if your server eventually issues the token. That would explain a success in your logs next to an error in Claude. Check the end-to-end latency of the token handler, and include any proxy or gateway in front of it, because the handler's own timing is only part of the path the response travels.